**Helping Claude pick between the sandbox and a local shell**

When a Claude API request gives `claude-opus-5-6` both the code execution tool and a client-run tool such as bash, the model can mix them up. Four statements address this. State is not shared between environments. `code_execution` serves general-purpose computation in Anthropic's sandbox. Client tools are for reaching the user's local system, files or data. A result needed in the other environment must be written explicitly into a subsequent tool call. Place these four statements in the system prompt.